Counting tokens with the Claude API's feature for that purpose is not possible from a `LanguageModelSession`, the session type of Apple's Foundation Models framework. Nothing in Apple's provider protocol represents the operation. For this reason the Swift package that supplies Claude to those sessions, Claude for Foundation Models (beta), lists token counting among its unavailable features, together with the Files API and beta headers.